**Q: Is there any official help for moving old Claude Python code off `httpx`, or am I working it out from stack traces?**

Two resources cover existing `httpx`-era code that uses the `anthropic` Python SDK. One is the v1 migration guide, kept in the anthropics/anthropic-sdk-python repository on GitHub. The other is a command:

```
/claude-api upgrade python
```

The move is needed because the `anthropic` package has been built on `httpx2` instead of `httpx` since version 1.0. Objects from the `httpx` package, including `httpx.Timeout`, `httpx.Client`, transports and limits, are rejected or fail at request time. Where your code imports the HTTP library directly, the line to write is `import httpx2 as httpx`.